**Q: I'm drafting my first protocol with the clinical-trial-protocol skill in Anthropic's anthropics/healthcare GitHub repository. Where do I say what the product looks like and who makes it?**

That goes in Section 6.2.2, "Formulation, Appearance, Packaging, and Labeling," of the NIH-FDA protocol template bundled with the skill as an asset. The template is a suggested format for Phase 2 and 3 trials run under an Investigational New Drug (IND) or Investigational Device Exemption (IDE) application. Describe the formulation, appearance, packaging and labeling of both the study intervention (the drug, biologic or device) and the control product, as supplied, and name the manufacturer of each. You can usually get this information from the Investigator's Brochure (IB), the package insert or the device labeling.